Amara maintains an open-source charting library. Her Claude Code shortcut for drafting release notes passed its first trial, yet a contributor found the wording ambiguous and had no idea what needed to be in place before running it. She asks what is left to do once such a thing basically works.

The answer in the command-development skill, from Anthropic's plugin-dev toolkit, is the refine step, the fifth and last in its workflow for slash commands (Markdown prompt files invoked by name). It follows testing and has four parts: improve prompt clarity, handle edge cases, add examples in comments, and document requirements.

For Amara, clearer prompt wording addresses the ambiguity, and documented requirements tell contributors what the command depends on. She also works through unusual inputs as edge cases and leaves sample invocations in comments for the next reader of the file.